Priya maintains a small server that gives Claude Code access to her lab's sample inventory. After an update, Claude seems to know only some of the actions she wrote, and she starts pasting descriptions of the others into her prompts. The place to look is the `/mcp` command. Her server uses MCP (Model Context Protocol), in which every tool has an input schema that describes the arguments it takes. Claude Code withholds any MCP tool whose input schema the Anthropic API would reject. In `/mcp`, the label `N tools left out` appears beside the affected server. Claude Code can also report the same problem this way:

```
Claude wasn't given N tools because the Anthropic API would reject their input schemas
```

Either message tells Priya how many tools Claude did not receive, and that invalid input schemas are the reason.